# How the official MCP Registry approaches moderation

The MCP Registry, currently in preview, is the official registry of Model Context Protocol (MCP) servers at `registry.modelcontextprotocol.io`. Its moderation policy is permissive by design. Four kinds of entries are removed: illegal content, malware, spam, and servers that are completely broken. The general aim is to keep the registry open.

Capacity explains much of this stance. The MCP Registry is a community-supported project, and its ability to moderate actively is limited. For closer review it largely depends on two other layers:

- **Upstream package registries**, such as NPM, PyPI, and Docker.
- **Downstream subregistries**, such as the GitHub MCP Registry.

The official registry sits between these layers and applies only its short list of removal criteria, leaving in-depth moderation mostly to the registries on either side of it.

The reach of the policy is equally narrow. It governs `registry.modelcontextprotocol.io` and no other registry. A subregistry may set a moderation policy of its own, so the four removal categories above do not tell you what the GitHub MCP Registry or any other subregistry will accept. Someone with a question about content shown on a particular subregistry should contact that subregistry directly.

These rules are not fixed. The maintainers say they are still learning how best to run the MCP Registry, and they might change the moderation policy in the future.